**Browser sign-in switch off, with a gateway or Amazon Bedrock proxy**

**Allow Claude Code to sign in with the browser instead of the Entra broker** is a switch for organizations that manage Claude Code in the terminal from the Enterprise Admin Console. While it is off and the gateway or Amazon Bedrock proxy connection uses the `broker` sign-in flow (the operating system's Microsoft Entra sign-in component), Claude Code can't use that gateway or proxy. Once a developer signs in to the organization, Claude Code doesn't start unless the developer's computer sets a provider itself.